**We're adding a second EKS cluster. Can its pods authenticate to the Claude API through the federation issuer we registered for the first one?**

No. Each EKS cluster has a unique OIDC issuer, and Workload Identity Federation needs one federation issuer registered per cluster. The `issuer_url` must be identical to the `iss` claim in the tokens that cluster projects into its pods, so the first cluster's URL cannot match. Because EKS issuers expose a public JWKS endpoint, set the `jwks` type to `discovery`. An issuer definition looks like this, with your new cluster's URL substituted:

```json
{
  "name": "prod-eks-uswest2",
  "issuer_url": "https://oidc.eks.us-west-2.amazonaws.com/id/6FA42E7BFDE8549CB...",
  "jwks": { "type": "discovery" }
}
```